Tomás writes a Claude Code plugin on his personal laptop and plans to share it with a client's engineering team. He wants to know when a protective layer will sit outside his plugin there.

That layer is `sec-default`, a mod (a plugin whose behaviour lives in a hooks module) that ships inside Claude Code and keeps an organization's configuration out of reach of plugins a person installs. It is seated outermost in these cases: on a machine with managed settings or a managed-mcp.json, for a Team or Enterprise organization, or wherever the HIPAA mod, `hipaa-default`, is on, in which case `sec-default` sits right behind it. Once seated, it stays seated from then on for the session. The exception is managed `prependPlugins`, which can say otherwise. Tomás therefore asks the client which of these conditions apply to their machines and their organization.